Marta, operations lead at a tutoring platform built on Claude, wants to start creating workspaces this afternoon so that her company can offer zero data retention (ZDR) on Covered Models to eligible customers. She assumes the paperwork can follow later.

The order is the reverse. The platform first accepts the Platform Zero Data Retention terms at portal.anthropic.com, and it completes the required steps for each model by the dates Anthropic provides.

Three situations call for checking with the account team first: the terms don't appear in the portal, the company uses Claude through a cloud platform, or it already signed ZDR terms outside the portal. If Marta opens the portal and finds no terms, her next move is to contact her account team. This setup applies to Legacy ZDR, not Enterprise Frontier Safeguards (EFS).